**Q: My understanding is that datapack-builder can start from more than just files I upload. Is that accurate, and how much history does it look for?**

That is accurate. In Step 1.1 of its workflow, where the input data is analyzed, the datapack-builder skill in Anthropic's Investment Banking plugin names three ways for Claude to reach material: uploaded documents, web search for public filings, or MCP server data. Claude then reviews how the data is structured and locates the financial statements, which typically cover 3-5 years of history. The same step has Claude identify management projections if they are included, note the fiscal year end date, and flag any data quality issues immediately.